**`user.message` leaves open calls open**

`user.message` reaches the agent while async tool calls are open in a Claude Managed Agents session, but it neither answers nor cancels those calls, except after some stops. The reply has no fixed moment: it might come before the calls end, after they end, or only once a script gives output. It might never show up as an `agent.message`, because text in a response that also starts or waits for a script can lack that event. A message that asks for a report makes one more likely.